**How do I see which workspaces a service account belongs to in the Anthropic Python SDK, starting from the service account's ID?**

Use the `workspaces` sub-resource under service accounts, `client.organization.service_accounts.workspaces`. Its `list(service_account_id, **params)` method sends GET /v1/organizations/service_accounts/{service_account_id}/workspaces and returns a `SyncPageCursor[ServiceAccountWorkspaceMember]`. To put the service account into another workspace, call `add(service_account_id, **params)` on the same sub-resource. That call is a POST to the identical path, and it returns a single `ServiceAccountWorkspaceMember`.

```python
# client is an Anthropic Python SDK client; params holds the request parameters
memberships = client.organization.service_accounts.workspaces.list(service_account_id)
membership = client.organization.service_accounts.workspaces.add(service_account_id, **params)
```

In both methods the service account's ID is the first argument.